After switching on conversation capture for a class-timetable helper, a developer finds that data exported by the Claude API still has no prompts, and the user identifier is blank. Data sent from the app's own code looks complete.

One condition in Claude API OpenTelemetry tracing produces exactly this pattern. When an organization has a HIPAA or FERPA data-handling restriction with Anthropic, its destinations export metadata alone, whatever content mode they were given. Choosing Full content for the destination doesn't override it. Those destinations also omit three further items:

- `user.id`
- the `custom_id` of batch requests
- refusal categories

The restriction doesn't touch spans (the steps of a trace) emitted by the Anthropic SDK, which explains why the app's own data was whole. The developer's next step is to find out whether the organization has such a restriction, since changing the destination's mode would have no effect.